Thematic analysis, as the synthesize-research skill in Anthropic's product-management plugin describes it, is "the core method for synthesizing qualitative research." It has six steps in order: familiarization, initial coding, theme development, theme review, theme refinement and report. Familiarization means reading through all the data to get a feel for the overall landscape before coding, that is, tagging, anything.